`/ip-legal:invention-intake` is the first-pass invention disclosure screen in the ip-legal plugin of Anthropic's claude-for-legal repository. Its first requirement comes before any look at the invention: Claude is instructed to read the practice profile, the file that describes how the company handles its IP work, at this path:

```
~/.claude/plugins/config/claude-for-legal/ip-legal/CLAUDE.md
```

If that file is missing or still contains placeholders, the skill tells Claude to stop and run `/ip-legal:cold-start-interview`, the interview that writes the profile. Reading the disclosure comes only after the profile has been loaded.